**Q: Where do I enable Priority Tier for `claude-fable-5-2`? It works for our Claude Opus 4.8 traffic and I can't find the equivalent.**

You won't find one, because Priority Tier isn't supported on Claude Fable 5.2. Claude Opus 4.8 supports it, so moving between these two models means giving it up for the traffic that you move.

If your organization holds a Priority Tier commitment, plan capacity for Claude Fable 5.2 separately as part of the migration. Check your Claude Fable 5.2 rate limits as well before you shift production traffic. An organization with no Priority Tier commitment has nothing to do for this item.